**Where the Commercial Counsel plugin keeps its configuration**

The Commercial Counsel plugin (`commercial-legal`) in Anthropic's claude-for-legal repository stores a team's configuration in a single file, known as the practice profile. It is a plain-English document about the team, written by the cold-start interview, and its path is:

```
~/.claude/plugins/config/claude-for-legal/commercial-legal/CLAUDE.md
```

According to the plugin's README, the configuration stored there survives plugin updates.